**For each cost code, I want the share that came from claude.ai projects. Separate report, or one request?**

One request works. In the Usage and Cost Analytics API cost report, keep the tag grouping and add `claude_project_id` beside it, shown here for the Python SDK:

```python
group_by=["tags.claude_apps[cost_code]", "claude_project_id"]
```

Then, for each `cost_code` value, add up the rows that have a project ID. That sum is the part of the value's cost that comes from projects.

Grouping by `tags.claude_apps` has limits, so check them before you add another dimension or change the date range. Reports with chat and session tags are a beta feature for eligible Claude Enterprise organizations.